A travel-itinerary builder routes incoming notifications by reading the first `type` it finds, and every customer-approval message from Anthropic lands in the "unrecognized" queue.

The router is reading the wrong level. In Claude Platform's example payload for the webhook that signals a possible Enterprise Frontier Safeguards (EFS) status change, the outer `type` is just `"event"`, and the specific name sits inside `data`:

```json
{
  "type": "event",
  "id": "whe_8c1d3e7a2f9b4d6e0a5c7f1b3d9e2a4c",
  "created_at": "2026-11-20T17:02:41Z",
  "data": {
    "type": "user_profile.program_status_updated",
    "user_profile_id": "uprof_011CZkZCu8hGbp5mYRQgUmz9",
    "id": "uprof_011CZkZCu8hGbp5mYRQgUmz9",
    "organization_id": "org_011CZkZBj9RsYd3wNcHvKq6t"
  }
}
```

Matching `data.type` against `user_profile.program_status_updated` fixes the routing. The two `id` fields also differ. The top-level one begins `whe_` and sits beside the `created_at` timestamp, while `data.id` repeats the `uprof_` value in `data.user_profile_id`, the customer's user profile. The `organization_id` begins `org_`. No EFS status appears anywhere in the payload.